To be thorough, the offboarding script of a crop-advisory app makes two calls in a row: one to `api.anthropic.com` and one to `auth.claude.com` naming the same customer profile. A new teammate asks whether each catches something that the other misses.

They target the same set. With Linked billing in Claude Platform OAuth (a beta that might not be suitable for production use), `POST /v1/user_profiles/{id}/unlink` ends all connections of the app named in `oauth_app_id` on that user profile. A connection is the record that ties the customer's Claude organization to the profile. A revocation request to `auth.claude.com` that carries `user_profile_id` ends exactly those connections too.

The team can keep either route for its normal path. The revocation request differs only when it sends `connection_id` in place of `user_profile_id`, which ends that one connection.